Ingrid is the Owner of her design studio's Claude Team workspace, and her designers keep asking when Claude can read their SharePoint briefs. On Team and Enterprise plans, the Microsoft 365 connector has to be added for the organization before anyone connects. Ingrid does it this way:

1. She goes to **Organization settings > Connectors** (claude.ai/admin-settings/connectors). If **Add** appears, she selects it, then **All available**. Otherwise she opens the directory from that page. She finds **Microsoft 365**.
2. She selects an option such as **Connect for your team** or **Make available to org members**, which may be under **Admin**.
3. She reads **Microsoft Entra Admin setup required**, selects **I understand**, and continues.

**Microsoft 365** now appears in her list on the **Connectors** page. The designers can connect only after a Microsoft Entra Global Administrator approves the connector.